Once your team's Safety Case Response is in your bucket, Anthropic can read it, along with the Safety Cases stored there, but Anthropic's identities can neither modify it nor write one. They also can't read Transcripts, the prompt and response copies meant for your team. This holds in the Enterprise Frontier Safeguards beta whether the bucket is on Google Cloud Storage or Amazon S3. For an Amazon S3 bucket, the read access runs through what is called the review role.